**Disk quota and inodes can block a Claude Code login refresh**

Every file uses up one inode regardless of how large it is, so deleting many small files frees more inodes than deleting a few big ones. This matters in Claude Code when a disk looks like it has room but inodes or your disk quota have run out. Start by removing files you own on the disk holding the config directory, and move on to clearing small files in bulk if the failure repeats. Either shortage shows up as the full-disk error beginning `Could not refresh your login: the disk that holds the Claude Code config directory`.